# Planning a provisioning pipeline that manages federation rules

A platform team wants a pipeline that sets up Claude API access for new services. The pipeline itself authenticates with Workload Identity Federation, so it needs a federation rule of its own, and it will create rules for other workloads.

**The pipeline's rule.** Administrative work calls for the `org:admin` scope, which gives full access to the Admin API (organization members, invites, workspaces and API keys, for example) apart from a few requests. The rule has to target a service account with `organization_role=admin`, because the account's role, `developer` or `admin`, determines which scopes a rule can grant.

**What the pipeline can automate.**

| Task for an `org:admin` token | Allowed? |
| --- | --- |
| Create or modify a `workspace:developer` rule | Yes |
| Create or modify a `workspace:inference` rule | Yes |
| Create or modify a rule with another scope, such as `org:admin` or `workspace:manage_tunnels` | No |
| Update an issuer that backs a rule with another scope | No |

**The default for new services.** Most of the team's services send prompts to Claude and do nothing more, so the pipeline assigns them `workspace:inference`. Within the rule's workspace, that scope reaches Messages (streaming and token counting included), Models, and the OpenAI-compatible chat endpoint. It fits workloads with no need to manage Files, Skills or other resources.

**The limit on each service.** A rule's `oauth_scope` caps every token minted under it. A service's effective permissions are the intersection of that scope and its service account's role.